# Onboarding message: using Claude Enterprise without running out of usage

Welcome to our Claude Enterprise organization. A few habits will help your usage last through the month.

**Know what is counted.** Usage is measured in tokens, and longer prompts and longer conversations consume more. Sessions in Claude Code and Claude Cowork are significantly heavier than chat, so a single long coding session may use many more tokens than an ordinary chat. Your own figures are under Settings → Usage.

**Pick the model at the start.** Our organization sets a default model for new conversations, and you may still select another one. Anthropic's guidance is to use Sonnet for most everyday tasks and Opus for complex work with many steps, such as coding. Make the choice when the task begins.

**Look at the selector every time.** The model selector remembers whatever you chose last, unless an admin has turned on Always start with the default model. If you picked Opus for a hard problem yesterday, it may still be selected for a short email today.

**Match the effort to the job.** Next to the model name you will see the effort level. Raising it produces more thorough responses at the price of more tokens.

**If you reach your spend limit.** You lose nothing that has already been produced. The request in progress finishes, and later ones are blocked, which can leave a multi-step Claude Code or Cowork task paused before the end. You can continue as soon as an admin raises your limit, or when limits reset on the 1st of the month at 00:00 UTC.